The frontmatter of the StockPilot weekly-report skill, in Anthropic's anthropics/cwc-workshops repository, is the header block at the top of its SKILL.md file. It sets the name to `weekly-report`, describes the skill as the structure and data sources for the weekly inventory report, and lists three task phrasings for which the skill should be loaded.

```yaml
---
name: weekly-report
description: Structure and data sources for the weekly inventory report. Load this when the task is "weekly report", "Monday report", or "summarize inventory status".
---
```